The owner of a language school uses a Windows program for lessons. She asks her contractor whether video classes could run inside that program, in the school's own layout, and what kind of programmer the job needs.

The Zoom Meeting SDK for Windows fits the request. The zoom-meeting-sdk-windows skill, part of the Zoom plugin in Anthropic's knowledge-work-plugins repository, describes it as a native C++ SDK for embedding Zoom meetings into Windows desktop applications. The work therefore calls for a C++ developer.

The skill names three things that the SDK supports. The first is custom UI architecture with raw video/audio data, which bears on the school's own layout. The second is headless bots, programs that join meetings without a UI. The third is deep integration with meeting features, among them chat, screen sharing and breakout rooms.